**My Go service logged nothing when the network dropped**

*Odd one. During a connectivity blip my Claude API calls failed, yet my `switch` on `StatusCode` never ran. Isn't every error from the Go SDK an `*anthropic.Error`?*

Only the ones that come from a non-2xx API response. When `errors.As` doesn't match `*anthropic.Error`, you are holding a transport-level failure, for example a `*url.Error` wrapping a `*net.OpError`. Your `switch` sits inside the branch that matched, so those failures skipped it. Give them their own `else` branch:

```go
_, err := client.Messages.New(ctx, params)
if err != nil {
    var apierr *anthropic.Error
    if errors.As(err, &apierr) {
        // API error response: branch on apierr.StatusCode
    } else {
        // transport-level error (*url.Error wrapping *net.OpError, etc.)
    }
}
```

Put your logging for the connectivity case in that `else`.